`Please think hard before responding.` is the line that asks Claude for more adaptive thinking on a single turn when it closes a user message. Adaptive thinking is the Claude Platform feature in which Claude determines whether and how long to reason. To raise thinking on all turns, put this in the system prompt instead:

```text
This task involves multistep reasoning. Think carefully before responding.
```